**Once my site is deployed, I figure I'll have to leave Claude Code for domain and DNS chores, since Hostinger Connector can't handle those. Correct?**

That's mistaken. Beyond deployments, the Hostinger Connector plugin lets Claude search for domains and register them, edit DNS records and snapshots, and check build logs. It reaches the business side of a Hostinger account as well: Claude can manage mailboxes, online stores, email marketing contacts, subscriptions and orders. For a DNS change you state the request in plain words, such as "create an A record pointing example.com to 1.2.3.4", and Claude picks the right tool without you leaving your coding environment.